Running each eval case several times raises the question of how to fit those outcomes into a single table cell. For pass/fail grading, hillclimb reports the share of repetitions that passed along with the raw count, as in `67% (2/3)`; this is the rep-level pass rate, used for binary metrics when `reps > 1`. For numeric grading, the cell gives an average and a spread, written `mean ± sd`, which is the format that the hillclimb report applies to float metrics.